When a script already holds the ID of an API key, such as `apikey_01BcDeFgHjKmNpQrStUvWxYz`, and needs the details of that one key, it can look the key up by ID through Anthropic's Admin API. The lookup covers API keys in your own organization and returns one key per request, with the secret value always withheld. The call for this job is Retrieve API Key, an HTTP GET to `/v1/organizations/api_keys/{api_key_id}`, and it needs an Admin API key.